**Four mistaken assumptions about the Claude code execution tool**

The code execution tool in the Claude API lets Claude run Bash commands and work with files in a sandboxed container. These assumptions lead to bugs.

*"Every request starts from nothing."* A request can pick up an existing container. Pass the `id` from an earlier response's `container` object in the top-level `container` parameter, and the files created there are still present.

*"Reusing the container also keeps my DataFrame in memory."* Files persist with reuse, but Python interpreter state persists only with `code_execution_20260120` or later together with programmatic tool calling. Claude Haiku 4.5 accepts the newer tool versions, yet those two capabilities aren't available on it, so the newer versions behave like `code_execution_20250825` there.

*"An old container ID always works."* Once a container has expired, which happens 30 days after creation, referencing it produces an error and nothing is restored. The remedy is to send the same request without `container`, which yields a new one.

*"A model-fitting job can run as long as it likes."* The libraries for such work are ready to import: pandas, numpy, scipy, scikit-learn and statsmodels for analysis, matplotlib and seaborn for charts, sympy and mpmath for math, and tqdm, python-dateutil, pytz and joblib as utilities. Time is limited, however. A tool call that goes beyond the maximum execution time ends with the `execution_time_exceeded` error. Under programmatic tool calling there is an added cap of 90 seconds of wall-clock time per REPL cell.